The founder of a six-person startup pays for an AI coding assistant and wants to see, for each engineer, what the money buys. A single monthly bill does not tell him.

The Claude Code ROI guide in Anthropic's claude-code-monitoring-guide repository sketches a per-developer answer in pseudocode. It treats `user.account_uuid` as the developer ID, sums four telemetry metrics per developer, and divides cost by output:

```
developerId = user.account_uuid
totalCost = sum(claude_code.cost.usage) by (developerId)
prCount = sum(claude_code.pull_request.count) by (developerId)
commitCount = sum(claude_code.commit.count) by (developerId)
linesAdded = sum(claude_code.lines_of_code.count{type="added"}) by (developerId)
avgCostPerCommit = totalCost / commitCount
avgCostPerLine = totalCost / linesAdded
```

The results are an average cost per commit and an average cost per added line. The same guide rates pull request counts as highly reliable, commit counts as medium reliability, and lines of code as low reliability, since refactoring may reduce lines while improving quality.